**Asking about a photo through an API request**

A developer who wants a photo described, or a poem written from it, can send the photo and the instruction in the same Claude API request. This works because Claude models accept images as input. In one Claude Cookbook example from March 3, 2024, `claude-opus-5-5` received a photograph with the prompt "Describe this image in two sentences." and identified the Inca citadel of Machu Picchu in Peru, with the peak of Huayna Picchu behind it.